### Showing surrounding lines and ignoring case in a Python Agent SDK search

Seeing the lines around a match often helps in reading it. In the Python Agent SDK's `Grep` tool, lines on both sides are requested with `context` or its alias `-C`, preceding lines with `-B`, and following lines with `-A`, each given an integer. Ignoring case calls for `-i`, and line numbers call for `-n`. When only the matching fragment of each line is wanted, the key is `-o`. All of these inputs are optional.

```python
{
    "pattern": "timeout",
    "output_mode": "content",
    "-i": True,
    "-n": True,
    "context": 2,
}
```